A greenhouse-automation startup is writing a thin HTTP client for an assistant that reviews sensor exports. The developer has stubbed four modules, one each for the assistant's definition, its conversations, its machine template and the machine itself, but can't find a route for the last one.

Claude Managed Agents has four core concepts, and only three have API endpoints:

- Agent, `/v1/agents`: the persisted, versioned definition of capabilities and persona.
- Session, `/v1/sessions`: a stateful interaction with an agent that produces an event stream.
- Environment, `/v1/environments`: a template defining the configuration for container provisioning.

The fourth concept, the container, is the isolated compute instance where the agent's tools execute, and it has no endpoint. The client therefore needs three modules. Settings for how the container is provisioned go in the environment template.